**What to install when a Linux Zoom meeting app reports SDL2 problems**

A developer who runs into errors about SDL2 on CentOS 8/9 should install SDL2-devel with yum. On Ubuntu 22/23 the remedy is a trio installed with apt-get: libegl-mesa0, libsdl2-dev and g++-multilib. The advice applies when such errors actually appear. It comes from the Linux reference for the Zoom Meeting SDK, one of the files in the partner-built Zoom plugin for Claude in anthropics/knowledge-work-plugins.